Effective, efficient, ethical and safe are the qualities that Claude Academy's course for students attaches to thoughtful interactions with AI. A learner who wants a structured way to work toward such interactions gets one by completing AI Fluency for Students. The course provides a framework for this purpose, and that framework is known as the 4Ds.